**Q: I'm new to administering Claude Code. We deliver managed settings from a couple of places, and I'd like to see which ones a particular developer's machine actually combined. Is there a quick check?**

Run `/status` in Claude Code on that machine and read the `Setting sources` line. It confirms which sources were combined there.

The check is useful after changing `managedSourcesBehavior`, the managed setting (Claude Code v2.1.242 or later) that decides whether one managed source applies or every admin source is combined. Under the default, `"first-wins"`, the selected source supplies the policy, with lower sources adding only the keys Claude Code reads from every admin source. Under `"merge"`, every admin source you deliver contributes its keys.